**Attribution as an opt-in setting for Claude search results**

A `search_result` block is a content type in the Claude Messages API that wraps a piece of the developer's own content together with a `source` and a `title`. The feature is stable and available on every Claude model. Supplying such a block does not by itself produce citations, because attribution starts out switched off. Each block turns it on through its own `citations` field:

```json
{
  "type": "search_result",
  "source": "https://docs.company.com/guide",
  "title": "User Guide",
  "content": [{ "type": "text", "text": "Important documentation..." }],
  "citations": { "enabled": true }
}
```

Once `citations.enabled` is `true`, a model such as `claude-opus-5-6` marks up its answer: the text blocks that rely on the search result carry citation references pointing back to it. No special prompting is required. A prompt that asks for only JSON is the exception, since that response might contain few or no citations.

Although the field lives on individual blocks, the choice is made for the request as a whole. All search results in a request are enabled, or all are disabled, and a request that combines the two states results in an error. Because an omitted field means disabled, forgetting it on one block out of many creates exactly that combination.

One situation removes the "all disabled" option. If the web search tool, which gives Claude access to current web content with cited sources, is enabled in the same request, citations must be on for every `search_result` block.

Managed Agents treats the field differently: search results are accepted only in tool results, each block must include `citations` with `enabled` set to `true`, and `agent.message` events still don't include citations.